**Tracing why Office crashed or froze**

An admin working out why Office failed during Claude for M365 use begins with the time of the problem, the key to every record, plus the user's transcript. Next come records found only on Windows. A daily crash and hang timeline is in Reliability Monitor, a crash appears as event 1000 and a hang as event 1002 in Event Viewer, and reports are kept by Windows Error Reporting. Add-in CPU and error events follow in the Office Telemetry Log, also Windows only and off until an admin enables it. Last, a trace for every user turn is in your OpenTelemetry collector.